**Switched to WithRawResponse and lost my Message**

*I changed my C# code to `client.WithRawResponse.Messages.Create(...)` so that I could look at headers. Now what I get back isn't a `Message`. Do I need to parse the JSON body myself?*

You don't. The raw response in the Anthropic C# SDK has a `Deserialize()` method that produces the same typed object a plain Claude API call returns. It has to be awaited. Declare the response with `using var`, then deserialize it:

```csharp
using var response = await client.WithRawResponse.Messages.Create(new MessageCreateParams
{
    Model = "claude-opus-5-6",
    MaxTokens = 1024,
    Messages = [new UserMessageParam { Content = "Hello" }],
});

Message message = await response.Deserialize();
Console.WriteLine(message.ID);
```

Your existing code that works on a `Message` can take `message` from here.